Claude Opus 4.7 appears in the effort lists of every cloud platform apart from Microsoft Foundry (hosted on Azure). Effort is the parameter that sets how many tokens Claude spends on a response. On Amazon Bedrock, the model is listed under both the Messages API and Managed Agents. It is also listed on Amazon Bedrock (bedrock-runtime), Claude Platform on AWS, both Claude Models on Google Cloud offerings and Microsoft Foundry (hosted on Anthropic).